`ref` is the attachment field that holds an artifact's file path in the claude-api skill's eval results. Its value should be relative to the flow root, the eval's directory at `.claude/hillclimb/<flow>/`. The rule holds for both report builders: the full viewer, which renders the artifact, and the lite report, whose reader opens the path directly. This attachment points at a file under the `baseline` variant directory:

```json
{"kind":"pdf","ref":"baseline/inputs/case_3.pdf","alt":"source doc"}
```